A count of 500 changed files or fewer is the condition for listing files in Claude Code's `/diff` pane once a comparison base has produced a listing too long for the host to return whole. From then on, fetches of that base get the count from `--shortstat` before listing anything. Until such a listing occurs, `--shortstat` is not run. That ordering is the diff mod's; the built-in panel calls `--shortstat` up front, or within the same git following a short listing of the base.